To see who submitted a spend limit increase request and who resolved it, read `actor` and `resolved_by` in the response of the Claude API's beta Approve Spend Limit Increase Request endpoint. When either is a user, it has `user_id` (such as `user_01WxYzAbCdEfGhJkMnPqRsTu`), `name`, `email_address` and `deleted`; the name and email can be null for an unavailable or deleted account. `resolved_by` may instead be null or a scoped Admin API key. The user form is tagged `"type": "user_actor"`.